The head of the records division is transferring to another post, and her deputy should become the lead person for the division's Claude workspace. Lin, who oversees the agency's whole deployment, needs to hand that top role over.

In Claude for Government, the role is called Primary Owner, and the division's workspace is an organization. A tenant administrator such as Lin can grant or remove the Primary Owner role on the organization's Users page. Lin gets there by clicking the organization's name on the Organizations page, which opens the organization admin view where she acts as an Owner. One exception applies: if the organization manages its own billing account (the credit and seat pool that funds it), the tenant administrator cannot grant or remove the role this way. Lin should confirm that the records division is not in that situation.